# Tool permissions in a Claude Managed Agents session with async tools

A Claude Managed Agents session created with `async_tools={"type": "enabled"}` lets the agent keep working while its tool calls are open. The session stays `running` while anything else can continue, so a Python client acts on each tool-use event when it arrives and doesn't wait for an idle event.

Three event types announce a call: `agent.tool_use`, `agent.mcp_tool_use` and `agent.custom_tool_use`. The last is a call to a custom tool, which your own code executes. The field `evaluated_permission` on the event decides what the client does.

| `evaluated_permission` | Client action |
|---|---|
| `"ask"` | Start an approval thread, for any of the three types |
| `"allow"` on a custom tool | Start a thread that runs the tool |
| `"deny"` | Don't run the call |

The approval thread reports its decision with a confirmation event whose `result` is `"allow"` or `"deny"`:

```python
reply = {"type": "user.tool_confirmation", "tool_use_id": call.id, "result": "allow"}
client.beta.sessions.events.send(session.id, events=[reply])
```

Sending `"allow"` is not yet the moment to start a custom tool. The client stores the `"ask"` event under its ID and waits for the server to echo a `user.tool_confirmation` with the same `tool_use_id` and a `result` of `"allow"`. It then starts the tool, provided that the call still has no result.

The output goes back as a `user.custom_tool_result` event with `custom_tool_use_id` set to the call's ID, a `content` list holding a text block, and `is_error`. A tool that raised sends its failure text with `is_error` set to `True`, and the agent reads that text. Empty output is replaced with "(no output)".

The two kinds of thread differ at shutdown. Approval threads use `daemon=True`, so an unanswered approval doesn't delay exit. Tool threads are non-daemon, so a tool in progress completes before the program ends.